**Troubleshooting: type errors with the proposed UI state types (Claude Agent SDK email agent demo, TypeScript)**

These entries apply to code written against the interfaces in the email agent demo's undated UI state proposal. Its checklist items are all unchecked.

**A listener's return value is rejected when it contains `success` and `message`.** Those are the required fields of `ActionResult`. A `ListenerResult` requires a different pair:

```typescript
const fromAction: ActionResult = { success: true, message: "Thread muted" };
const fromListener: ListenerResult = { executed: true, reason: "Invite parsed" };
```

**`refreshInbox` is not accepted on a listener result.** The optional `refreshInbox` boolean, `data` and `suggestedActions` (an `ActionInstance[]`) exist only on `ActionResult`. A listener result has `actions?: string[]`. Both types share the newly added `components?: ComponentInstance[]`, so either can return component instances.

**A component cannot read a result from `onAction`.** The props passed to a component, `ComponentProps<T = unknown>`, consist of `state: T` and `onAction(actionId, params)`, and `onAction` returns `void`. The call that yields a result is `triggerAction(templateId, params)` on `ComponentContext`, the context meant for backend operations. It returns `Promise<ActionResult>`.

**Fields on `state` are inaccessible.** The generic defaults to `unknown`. Supplying the state type, as in `ComponentProps<MeetingCalendarState>`, makes `state` typed.

**`notify` rejects its second argument.** On `ComponentContext`, `type` is optional and limited to `'info'`, `'success'`, `'warning'` or `'error'`:

```typescript
async function run(context: ComponentContext, templateId: string) {
  const result = await context.triggerAction(templateId, {});
  context.notify(result.message, result.success ? 'success' : 'error');
}
```

`ComponentContext` also supplies `uiState` (get/set) and `log(message, data?)`.